**Q: I got muting working in the Zoom Windows Meeting SDK straight from a controller under the meeting service. I assume remote camera control is also just one hop from `IMeetingService`?**

A: No, it takes two hops. The Zoom plugin's singleton hierarchy guide, in Anthropic's knowledge-work-plugins repository, lists both routes. Muting audio is one step down from the meeting service: `IMeetingService` → `IMeetingAudioController`, a Level 2 leaf with nothing beneath it. Controlling a remote camera goes through the video controller first and then to a helper at Level 3: `IMeetingService` → `IMeetingVideoController` → `IMeetingCameraHelper`. The guide gives `GetMeetingAudioController()` and `GetMeetingVideoController()` as the getter methods for the two Level 2 controllers.